**Getting the reply text out of a message in the Anthropic C# SDK**

*I assumed `message.Content` would be a string I could print after calling Claude from C#, but it's a collection. How do I get the actual words?*

`Content` holds content blocks, so you iterate over it and select the blocks that are text. Each block in the Anthropic C# SDK has a `TryPickText` method for this. Given `message`, the result of `await client.Messages.Create(parameters)`:

```csharp
foreach (var block in message.Content)
{
    if (block.TryPickText(out var textBlock))
    {
        Console.WriteLine(textBlock.Text);
    }
}
```

When a block is text, the `if` succeeds and the `out` variable `textBlock` exposes the string through its `Text` property. Other blocks are skipped by the loop. Add `using System;` for `Console`.